**Reaching Ghostty, Kitty, or iTerm2 with notifications from a tmux pane**

Getting Claude Code's desktop notifications out of tmux and into Ghostty, Kitty, or iTerm2 depends on your versions. If Claude Code is earlier than v2.1.326, or tmux is earlier than 3.3 and so lacks passthrough, name the terminal in Claude Code's `preferredNotifChannel` setting: `"ghostty"`, `"kitty"`, or `"iterm2"`. Otherwise the `allow-passthrough` line in `~/.tmux.conf`, followed by a Claude Code restart, handles it:

```bash
set -g allow-passthrough on
```

Only visible panes notify under this setup. A pane whose window is not the one on screen stays quiet.